Which client requests get through while an agent is paused on a self-hosted Claude Managed Agents server? Sending a tool result works, as long as no interrupt is in the same request. Creating a session doesn't work, and neither does sending a message or confirming a tool call. To tell this rejection apart in your error handling, look at `error.details.error_code` in the `400` response, where the value for a paused agent is `agent_paused`.